**Installing the Claude GitHub App for Code Review**

The Claude GitHub App is installed on GitHub's install page, by an Owner of the GitHub organization, so that Claude Code's Code Review can reach repositories. The installer picks the GitHub organization that owns the repositories, chooses which repositories the app can access, and approves the requested permissions. When the install completes, the tab returns to Claude. If a **Finish connecting GitHub** button appears there, clicking it links the installation to the Claude organization.